**Code review flagged a CRM key sitting in our Claude Managed Agents agent definition. Where is it supposed to go, and how does a session pick it up?**

Move it into a vault, the secret store in Claude Managed Agents (beta). Every secret belongs there, and keys should stay out of agent definitions, system prompts, and messages alike.

A session gets a vault when you pass the vault's ID in the request that creates the session or the deployment. The field is `vault_ids`, spelled `vaultIds` in Java, `vaultIDs` in PHP, `VaultIds` in C#, and `VaultIDs` in Go.

Check your environment type first: environment variable credentials, the kind that sandbox code uses for API keys, are not available with self-hosted sandboxes.